**Analyzers, writers and the orchestrator in claude-for-legal**

Analyzers and writers are the second and third worker tiers in the managed-agent cookbooks of Anthropic's anthropics/claude-for-legal repository. Analyzers take structured JSON from readers, the tier that touches untrusted documents, and apply rules from the user's configuration. They have MCP read access for verification but no Write. Writers produce the final output, are the only tier with `Write`, and never see raw documents. The orchestrator has no Write and reads no raw documents: "It routes, it does not handle."